**One of our project tag values got archived. If I just add the same value to the tag key again through the Claude API, that brings it back to active, doesn't it?**

No, it stays archived. In the Claude API's beta Organization endpoints, this call adds a value to a project tag key's list:

```
POST /v1/organizations/apps/project_tag_keys/{project_tag_key_id}/values
```

When the value is already on the list, the call returns it unchanged. That holds for an archived value too: adding it again leaves it archived. Getting the value back in the response therefore doesn't tell you that it is unarchived, so check `archived_at` in the response to see its state.